A new team lead at an engineering consultancy asks which of the firm's servers checks sign-ins when the Claude Office add-in calls Foundry directly without keys. None does. On this keyless direct Foundry path, the claude-for-msft-365-install plugin explains, the customer has no backend and Azure validates the token.

The token's `aud` (audience) is `https://cognitiveservices.azure.com` and its `scp` (scope) is `user_impersonation`. Azure checks the signature and the audience, then authorizes the call by the user's **Cognitive Services User** role on the resource.

The lead also wonders whether `user_impersonation` means that a server swaps tokens for the user. It doesn't. It is a delegated permission for the add-in's per-user interactive sign-in, not a server-side on-behalf-of exchange, which Azure AI resources do not support.